The api-discovery component is part of the Treblle plugin in the Claude plugin marketplace. It has two jobs: checking Treblle for APIs and endpoints that already exist before new ones are built, and discovering what APIs an organization already has. According to its description, it is meant for use when the user is about to build, add, design or scaffold.